# How to register an OIDC issuer for workload identity federation

Workload identity federation (WIF) in a Claude organization depends on trusted OIDC issuers. The Create Federation Issuer endpoint, one of the Claude API's beta organization endpoints, registers an issuer that Anthropic will trust for WIF in your organization. Its route is `POST /v1/organizations/federation_issuers`.

**1. Get the right credential.** The call requires an OAuth access token with the `org:admin` scope. Run `ant auth login --scope org:admin`, or obtain the token from a workload identity federation rule. An Admin API key is not accepted here.

**2. Fill in the two required fields.** Both are strings. `issuer_url` is the value that the `iss` claim of a JWT is matched against, and it needs at least one character. `name` is the issuer's identifier. The body parameters `check_jti`, `jwks` and `max_jwt_lifetime_seconds` are optional, and so are the `anthropic-version` and `anthropic-beta` headers.

**3. Send the request.** In this curl command, `OAUTH_TOKEN` holds the token from step 1.

```bash
curl https://api.anthropic.com/v1/organizations/federation_issuers \
    -H 'Content-Type: application/json' \
    -H 'anthropic-version: 2026-10-21' \
    -H "Authorization: Bearer $OAUTH_TOKEN" \
    -d '{
          "issuer_url": "https://token.actions.githubusercontent.com",
          "name": "github-actions"
        }'
```

**4. Check the record that comes back.** The returned `BetaFederationIssuer` object says when things happened through `created_at`, `updated_at` and `archived_at`. It says who acted through `created_by_actor_id`, `updated_by_actor_id` and `archived_by_actor_id`. Each actor field holds a tagged ID that starts with `user_` or `svac_`, and each one may be null, so scripts that read them should handle an empty value.